**Discovered models and declared models**

Operators of a self-hosted Claude Managed Agents server, which is available by requesting access from an Anthropic account team, run a particular server release. Claude models keep arriving after that release ships, and the server can still use them. How much work that takes is decided by `inference.provider`, the setting that chooses where model calls go.

The five providers fall into two groups.

In the first group, the server discovers models. With `anthropic` (the Claude API, and the default) or `bedrock` (Amazon Bedrock), it consults the provider's model list and finds the newer model there. An operator usually changes nothing. The word "usually" matters, since discovery depends on the server being able to read the list and to find the model in it.

In the second group, the operator declares models. The server has to be told about the newer model in its settings file, and the setting has a different name depending on the destination:

- `vertex`, for Claude Models on Google Cloud (Google managed), uses `model_id_overrides`.
- `foundry`, for Microsoft Foundry, also uses `model_id_overrides`.
- `gateway`, for a model gateway that the operator runs, uses `model_map`.

The `gateway` provider has no special procedure for recent models. Every model used through the gateway is listed in `model_map`, whatever its age, so a newer model is simply one more addition.

In both groups, agents keep naming models by Claude API ID, such as `claude-opus-5-6`, and the server translates that ID for the provider. Whenever adopting a model involves editing a setting, the servers must be restarted afterward.